**Is the iOS runtime enough to test my tvOS and visionOS apps in Claude Code Desktop?**

*I've got Xcode with the iOS platform installed and iPhone testing works. Do I need to download anything else for the TV and headset builds?*

Yes, each platform needs its own simulator runtime. For an Apple TV simulator in the iOS Simulator pane, install the tvOS simulator runtime; for an Apple Vision Pro simulator, install the visionOS simulator runtime. If either is missing, download it from Xcode's Components settings. The pane is in public beta in Claude Code Desktop on macOS, and testing these platforms also requires Claude Desktop v18.35363.0 or later plus an Apple TV or Apple Vision Pro simulator to run on.